Catching a command like `chmod 777 file.txt` takes the pattern `chmod\s+777`, where `\s` stands for whitespace, and `rm\s+-rf` catches `rm -rf /tmp` in the same way. Matching `console.log("test")` needs escapes, giving `console\.log\(` with `\.` as a literal dot. Either eval( or exec( is matched by `(eval|exec)\(`, since `|` means OR, as in `(foo|bar)`, while `.*` matches anything. All of this is Python regex syntax, which is what patterns in Anthropic's hookify plugin use.